**Arguments to `client.beta.sessions.events.send` when answering a call**

`client.beta.sessions.events.send` in the Python SDK answers a paused tool call in Claude Managed Agents (beta). The first argument is the session ID, and `events` is a list containing the `user.tool_confirmation`. This call denies and gives a reason:

```python
client.beta.sessions.events.send(
    "sesn_011CZkZAtmR3yMPDzynEDxu7",
    events=[
        {
            "type": "user.tool_confirmation",
            "tool_use_id": "sevt_011CZkZcNqT9bT4Xuw6Zr3Mo",
            "result": "deny",
            "deny_message": "Use the staging project.",
        },
    ],
)
```

An approval has the same shape with `"result": "allow"` and no `deny_message`. The event named in `tool_use_id` must have `evaluated_permission` equal to `ask`.